A hotel booking assistant has a function that cancels reservations, and the C# backend executes it whenever the agent asks. The developer notices it ran for a request that should have waited for the front desk.

Claude Managed Agents (beta) reports a call to a custom tool, one that your client runs, as a `BetaManagedAgentsAgentCustomToolUseEvent`. Branch on `e.EvaluatedPermission?.Raw()`. On "allow", run it right away. On "ask", get approval and send a confirmation. On "deny", do nothing, because the server answers a denied call. Any other value should throw instead of running the tool.

```csharp
if (permission == "allow") await Run(call);
else if (permission == "ask")
{
    bool allowed = Approve(call.Name, call.Input);
    if (allowed) approved[call.ID] = call;
    await Confirm(call.ID, allowed);
}
else if (permission != "deny")
    throw new InvalidOperationException($"Not running {call.ID}: its permission is '{permission}'");
```

`Run`, `Approve` and `Confirm` are your helpers for executing and replying, deciding, and confirming. The `approved` dictionary holds calls until the server echoes the confirmation.